A subscriber on Pro, Max, Ultra, Team, or Enterprise, which are all of Claude's paid plans, can have Claude run recurring work automatically through scheduled tasks in Claude Cowork. If the message box still shows **Chat** and **Cowork** (the legacy interface), a Team user on web or mobile is using the feature in beta. An Enterprise user in that interface depends on an owner enabling Cowork on web and mobile before scheduled tasks work there.